**When to ask people to retry their Claude login through OneLogin**

Affected people should hold off on another login attempt until the admin has evidence that the re-sync worked. Their own part is short: clear the browser's cookies for claude.ai, then sign in via SSO. The evidence has three parts: a check for errors, the presence of the new email values, and agreement between those values and the email format that SSO sends. For an Enterprise plan or Console organization provisioning with SCIM, all of it comes from OneLogin's provisioning activity log.